**Q: I added a `credentialHelper` path next to `"credentialKind": "userGit"` in our marketplace entry as a fallback. Is that combination allowed?**

It isn't valid. In a plugin marketplace entry for Claude Desktop on 3P, `credentialKind` sets how Claude Desktop authenticates, and its values include `"userGit"`, `"inferenceCredential"`, and `"credentialHelper"`. The separate `credentialHelper` field holds the path of your helper. It's required when `credentialKind` is `"credentialHelper"`, and it's valid only in that case.

So either keep `"userGit"` and remove the path, or switch the kind:

```json
{
  "source": "github",
  "repo": "acme-corp/claude-plugins",
  "credentialKind": "credentialHelper",
  "credentialHelper": "/path/to/your/helper"
}
```

If you keep `"userGit"`, each device needs Git installed, even in Claude Desktop 20.12914.0 or later.